**Q: A teammate told me browser isolation settings are unrelated to performance when you embed a Zoom meeting on the web, so we can ignore them. True?**

The Zoom plugin in Anthropic's knowledge-work-plugins repository says otherwise. Its reference "Web: Performance and CPU (Meeting SDK)" lists, among its general performance levers for the Zoom Meeting SDK on the web, making sure that SharedArrayBuffer / cross-origin isolation is configured when required. Note the condition: the advice applies when the configuration is required, so it is not stated as a requirement for every integration. For the details, the reference points to a companion file named `sharedarraybuffer-gallery-view.md`.